Legacy zero data retention (Legacy ZDR) must be waited for when the Verification Portal says it copies ZDR to the internal organization you create for Enterprise Frontier Safeguards (EFS, in beta). Hold off on sending Claude requests from that staff-use organization until Legacy ZDR is on there, because earlier requests are retained. The company's other organizations aren't affected.